**Q: In html-plan's `doc-calls` block, a `+` row means I'm creating a brand-new function, right?**

Not by itself. In `doc-calls`, the call-tree block of the html-plan plugin from Anthropic's claude-plugins-community repository, `+` only says the call is new. What marks a new symbol is `**bold**`. A `+` row without bold is a new call to something that already exists.

```
+   <**SendLaterMenu**/>     @ web/src/composer/SendLaterMenu.tsx:12
+     POST /api/scheduled    @ web/src/api/scheduled.ts:9
-   legacyQueue(message)     @ web/src/composer/queue.ts:30   -- no longer used
```

Here `SendLaterMenu` is marked as a new symbol, and the `POST` row reads as a new call to something already there. Every line ends with `@ path:line`, optionally followed by `--` and one clause of explanation. A blank line starts a new entrypoint.